The image tag is not a free choice when deploying self-hosted Claude Managed Agents on Kubernetes. Both Helm charts look for images tagged with the release's version, the part of the release archive's name that follows the `v`. With that version in `TAG`, your registry in `REGISTRY`, and the node architecture (such as `linux/amd64`) in `PLATFORM`, these commands, issued at the archive's top level, produce the sandbox, dispatcher and server images:

```bash
docker buildx build --platform "$PLATFORM" -t "$REGISTRY/cma-sandbox:$TAG" --push kubernetes/sandbox
docker buildx build --platform "$PLATFORM" -f kubernetes/dispatcher/Dockerfile -t "$REGISTRY/cma-dispatcher:$TAG" --push .
docker buildx build --platform "$PLATFORM" -f kubernetes/server/Dockerfile -t "$REGISTRY/cma-server-image:$TAG" --push .
```